Amara is in the first month of a public health master's thesis on sleep and adolescent anxiety. Her advisor told her to "go read the literature," and she has a browser full of tabs and no idea which papers deserve her time first.

Claude can serve as her research assistant for the literature review. She starts by connecting PubMed to Claude and then tells Claude her research question. From there the work has three parts. Claude searches the database for relevant papers. It helps her identify which of those papers are most important to read. Then, as she uploads each paper and works through it, Claude organizes the findings. The collaboration covers the whole process, from initial discovery through final synthesis, so Amara can keep returning to the conversation as her reading progresses.